The server of the Chat SDK × Claude Managed Agents quickstart (`managed-agents/chat-sdk` in anthropics/claude-quickstarts) stores nothing. The conversation ID used by `useChat` on the chat page is a Managed Agents session ID. The sidebar is the sessions API, and transcripts are replayed from the session's event log. Compaction and prompt caching both happen inside the Managed Agents session.